A vulnerability-triage agent does its main work on one model and consults a second model for guidance on hard findings. The developer, at an organization verified for Claude Mythos 5.2, updates the main model from `claude-mythos-5` to `claude-mythos-5-2` and wonders whether the second model can stay as it is.

That setup is the advisor tool, which is in beta on Claude Platform. The model doing the task is the executor, and the model it consults is the advisor, which has its own `model` setting. A Claude Mythos 5.2 executor needs one of two advisors: `claude-mythos-5-2` or `claude-fable-5-2`. An older model left in the advisor's `model` field doesn't meet that rule.

The migration therefore has two model names to edit. When the executor becomes `claude-mythos-5-2`, the developer sets the advisor's `model` to `claude-mythos-5-2` or `claude-fable-5-2` in the same change.